Anthropic's Enterprise AI Transformation Guide for Retail advises establishing concrete success metrics that stakeholders understand and accept before launching any pilot. It says these typically span six dimensions. Adoption covers daily active users, feature utilization and session frequency. Efficiency covers time savings and inquiries handled per hour. Quality is the third dimension. Customer impact includes conversion, cart abandonment and repeat purchases. Revenue and margin impact includes sales lift, reduced markdowns, average order value and customer lifetime value. Satisfaction is measured through Net Promoter Scores (NPS), task difficulty ratings and willingness to recommend tools to colleagues.